A radio-drama studio asks Claude Opus 5 for an entire serial's scripts in one reply. The longest serials need more room than one reply allows, so the developer has been generating half a season at a time and patching the join by hand.

The ceiling being hit is Claude Opus 5's 128K-token max output, which is the limit on the synchronous Messages API. A higher one exists on the Message Batches API, where Claude Opus 5 supports up to 300K output tokens when the request includes this beta header:

```
output-300k-2026-03-24
```

Both pieces are required: the job goes through the Message Batches API, and it carries the header. The 300K limit is a beta feature, and synchronous Messages API calls stay at 128K. Batch API requests are also 50% off on input and output.